`--resume` brings a Claude Code session back into its worktree when you launch it from the main checkout or another directory of the repository. A worktree is a separate working directory with its own files and branch.

```bash
claude --resume <session-id>
```

Worktrees that Claude Code created with git under `.claude/worktrees/` are re-entered even when you launch from inside the worktree itself. Launching from inside other kinds of worktree can be declined.